**JSON outputs and strict tool use: what the two modes share**

Structured outputs applies a JSON schema in two places. JSON outputs shape Claude's response, and strict tool use (`strict: true` on a tool) shapes tool inputs. Both go through one grammar pipeline.

| Topic | What holds for both modes |
| --- | --- |
| Zero data retention (ZDR) | Eligibility is qualified, and restrictions apply to Covered Models. |
| What is stored | Prompts and Claude's outputs are not stored. The JSON schema alone is cached, for up to 24 hours since last use. |
| Enum and `const` strings | On Claude 5.5 and earlier, capitalization isn't guaranteed. Compare case-insensitively and avoid values that differ only in case. |
| Optional parameters | On Claude 5.5 and earlier, both kinds of schema draw on one per-request total of 24. |

The phrase "Claude 5.5 and earlier" means any model whose version number is 5.5 or lower, for example Claude Haiku 5.5 or Claude Fable 5.2, plus Claude Mythos Preview. Those models remain subject to the general JSON Schema limitations of structured outputs. They differ on keywords outside JSON Schema, on the capitalization of enum values, and on references to the root schema.

Structured outputs has stable status everywhere it is listed:

- Claude API
- Amazon Bedrock, Amazon Bedrock (bedrock-runtime), and Claude Platform on AWS
- Claude Models on Google Cloud (Anthropic managed) and Claude Models on Google Cloud (Google managed)
- Microsoft Foundry

An application on Claude Fable 5.2 that uses both modes in one request should count their optional parameters together and run enum values from either mode through the same case-insensitive check.